Kenji needs one chart to explain both which line is which model and what the dot sizes mean. Anthropic's eval-audit-and-sweep skill, in anthropics/cwc-workshops, uses two legends on its sweep plots. The series legend has one entry per model x thinking combination and is titled "dashed = thinking on", since that is the only non-obvious encoding. A second, small grey legend shows marker size for effort (low, medium, high). In the skill's example matplotlib skeleton, which is meant to be adapted, the first legend is kept with `ax.add_artist(leg1)` before the effort legend is built from `plt.Line2D` handles:

```python
leg1 = ax.legend(loc="lower right", title="dashed = thinking on")
ax.add_artist(leg1)
ax.legend(handles=[plt.Line2D([], [], marker="o", color="grey", ls="",
                              markersize=EFFORT_SIZE[e], label=f"effort = {e}")
                   for e in EFFORT_SIZE], loc="center left")
```

`EFFORT_SIZE` maps each effort level to a marker size. Legend titles are limited to what a reader can't infer from the entries.